**Finding out whether a Slack channel can reach the CRM**

A sales team about to ask Claude Tag for account status or a pipeline digest should first confirm that its Slack channel has the required Go-to-market connection, which pulls account and deal records. Adding a missing connection is something an admin can do. To see what is already connected, a user asks Claude directly in that channel with `@Claude what can you access from this channel?`.